`items` is the read-only list returned by the `anthropic_effective_spend_limits` data source of the Anthropic Terraform provider. Every entry carries nine read-only attributes: `actor`, `amount`, `auto_raise`, `currency`, `period`, `period_to_date_spend`, `scope`, `source` and `spend_limit_id`. The `period` attribute of an entry names the period that its effective limit and spend are reported for, and its available values are "daily", "monthly" and "weekly".

```hcl
data "anthropic_effective_spend_limits" "all" {}

output "periods" {
  value = [for row in data.anthropic_effective_spend_limits.all.items : row.period]
}
```